A developer at a small logistics company wants an assistant that can run scripts on shipment exports, fix the resulting files, look up port schedules online and call the company's outside tracking service. Her first plan is to write a separate executor for each of those jobs.

Claude Managed Agents, currently in beta, already covers all four. It is a pre-built agent harness that runs in managed infrastructure, and it gives Claude built-in tools in four categories. Bash runs shell commands in the sandbox. File operations work on files in the sandbox. Web search and fetch search the web and retrieve content from URLs. MCP servers connect the agent to external tool providers. She lists the tools and MCP servers when she creates the agent, then references that agent by ID in each session.